Dara maintains firmware in two repositories, one on GitHub and one on Bitbucket Cloud. She asked Claude Code to pull both over SSH, and both pulls failed, although she had allowed `github.com:443` and `bitbucket.org`.

Claude Code's Bash sandboxing limits which hosts Claude's shell commands can reach, and the `sandbox.network.allowedDomains` list names the permitted ones. An entry such as `github.com:443` excludes port 22, so a Git host used over SSH belongs in the list with no port. Her Bitbucket Cloud remote uses `ssh.bitbucket.org`, which an entry for `bitbucket.org` doesn't cover, so that host needs a separate entry. Her corrected list:

```json
["github.com", "bitbucket.org", "ssh.bitbucket.org"]
```

Because her office routes traffic through a corporate proxy, Dara also has to confirm that the proxy permits port 22.